An architect named Farida imported two projects into Claude Desktop on third-party (3P). She started a new task in one and never touched the other. Now she wants to back out the import and asks what happens to each project and to its memory notes.

She undoes the import with **Remove**, found under **Import history** in **Settings > Import & export**. In Claude Desktop 20.24353.0 or later, **Remove** keeps a project in which she started a chat, a task, or a Code session, so the project with her new task stays. The untouched project can be deleted, and when **Remove** deletes a project, its memory notes go with it. On an earlier version, she should delete a project's notes before removing the import if she wants them gone. **Remove** can't be undone.